# The Markdown body of `SKILL.md`

The body of an Agent Skills `SKILL.md` file is the Markdown that follows the YAML frontmatter, and it contains the skill instructions. It has no format restrictions, so authors can write whatever helps agents perform the task effectively. Three kinds of content are recommended, though not required:

- Step-by-step instructions
- Examples of inputs and outputs
- Common edge cases